Switching an application's target from a pre-Claude 4 model to Claude 4 or later also changes which text editor tool `type` belongs in its Claude API requests. The newer models use `text_editor_20250728`; the earlier ones use `text_editor_20250124`. No beta header is involved in either case. Versions related in this way, where the choice follows the model rather than a feature, are called model-keyed.